**Container interfaces versus host interfaces**

Seeing MCP Inspector v2 bound to `0.0.0.0` inside its container does not by itself tell you who on the network can reach it. Host exposure depends on the `-p` flag, for example `-p 127.0.0.1:6274:6274` for this machine only. The all-interfaces bind is needed so that `-p` can reach the Inspector at all, and it applies to the container's side. For that reason the image ships with `DANGEROUSLY_BIND_ALL_INTERFACES=true`.